**Retry must match the refused request, yet the API tells me to remove fields?**

*I've been careful to copy every setting into my fallback credit retry on the Claude API. Now I get this, with field names filled in.*

```text
fallback_credit_token: {fields} must be omitted from the retry to redeem the token
```

Follow the message. The fallback model, the one that your retry targets, doesn't accept certain settings that were on the refused request, and the error lists them where `{fields}` appears. Delete those fields and send the retry again. The token is still usable, so include the same one. This error is a 400 `invalid_request_error` in the fallback credit beta, whose header is `fallback-credit-2026-07-01`.